**Q: Did the original Token Weather pitch already know which Claude Code API supplies token counts?**

No, the pitch left that open. Claude's idea for the Token Weather mod said, "I haven't confirmed which event or call gives the token counts, so that needs a check." The answer came during the build, which found `$.session.usage()`. That call returns the same figures as the Claude Code status line, and as a result the finished mod shows real context-window numbers instead of an estimate. The mod calls it after each main-loop turn and reads the `context` value from the result.